Turning a team's recent commits and pull requests (PRs) into a brief update for a standup, the short status meeting, is a task covered in the Claude plugin marketplace. Under the heading Standup Summary, the listing for the Engineering plugin suggests this request: "Summarize our team's recent commits and PRs into a standup update".